Customers who hit an error often copy the message and paste it straight into a search box, so a help article should contain that error text word for word. A customer locked out of an account says "can't log in", while "authentication failure" is the internal term, and the article should use the customer's phrase. Both rules come from the keyword optimization guidance that the `/kb-article` skill gives Claude. That skill drafts knowledge base articles and ships in the customer-support plugin of Anthropic's knowledge-work-plugins repository.